**Q: Should I just switch on prompt caching for every Claude API call? How many repeat requests does it take before it's worth it?**

A single cache read is enough to save money, and each further read saves more. Two conditions have to hold. The prefix, meaning the text from the start of the request through the `cache_control` marker, must be long enough to meet the model's minimum, and it must be read again within five minutes under the default settings. Marking every call isn't a good idea, though, because a cache write costs 25% more than normal input. If you send a prefix only once, you pay that extra amount for the write and save nothing.